**Why a headers helper should fail on a missing argument**

A headers helper script, which supplies the auth header for a `managedMcpServers` entry in Claude Desktop on 3P, can be launched with an empty argument list even though the configuration defines arguments for it. This happens on app versions that do not recognize the `headersHelperArgs` setting: they run the `headersHelper` script and pass nothing. The script should therefore check for each required argument and fail if one is absent.